A developer of a customer-support triage service holds a Slack token, the date it expires and the details for renewing it, and wonders how to describe all of that to the agent platform. In Claude Managed Agents, credentials for MCP servers are stored in vaults, and the Go SDK (beta namespace) describes an OAuth one with `BetaManagedAgentsMCPOAuthCreateParams`:

```go
oauth := &anthropic.BetaManagedAgentsMCPOAuthCreateParams{
    MCPServerURL: "https://mcp.slack.com/mcp",
    AccessToken:  "xoxp-...",
    ExpiresAt:    anthropic.Time(time.Date(2026, time.April, 15, 0, 0, 0, 0, time.UTC)),
    Refresh:      refresh,
}
```

`MCPServerURL` names the server the token is for, and `AccessToken` carries the token as a plain string. `ExpiresAt` takes a Go time value wrapped in `anthropic.Time(...)`. `Refresh` holds the renewal details; `refresh` here is an `anthropic.BetaManagedAgentsMCPOAuthRefreshParams` value. The pointer goes in the `OfMCPOAuth` field of the `Auth` union when calling `client.Beta.Vaults.Credentials.New`.